**Q: Multi-user version of the Chat SDK × Claude Managed Agents quickstart: how do I keep each person's chats separate?**

Tag each session with its owner and filter on that tag. In this quickstart each browser conversation is a Claude Managed Agents session. After replacing the demo `getUser` with a real lookup, write the resolved user ID into the session's `metadata` when the session is created.

Then filter on that value in two places: `listSessions`, and `ownedSession`, the gate in `src/managed-agents.ts` that every session-touching route goes through. With both filters in place, one user cannot list another user's conversations or replay them.